All 12 claude-for-legal plugins from Anthropic share one set of company details, so editing the company name, industry, jurisdictions, practice setting or stage reaches beyond the corporate-legal plugin. Such edits are saved to the shared file:

```
~/.claude/plugins/config/claude-for-legal/company-profile.md
```

Claude is also instructed to tell the user that the edit affects all 12 plugins. Both the destination file and the notice are specified in the `/corporate-legal:customize` skill.